**`gen_ai.conversation.id` on Claude tool spans**

`gen_ai.conversation.id` is a string attribute on OpenTelemetry tool spans from the Claude API and the Anthropic SDK, and it holds the session thread ID. The API's spans for a Messages API request don't have it. In the SDK's Messages tool runner, the value is the conversation ID that the application passes with the `conversation_id` option, and the attribute is absent if the option isn't passed. Some languages spell the option differently:

| SDK language | Option |
| --- | --- |
| TypeScript, Java, PHP | `conversationId` |
| C# | `ConversationId` |
| Go | `option.WithOpenTelemetryConversationID()` |